Security engineer Priyanka receives two vulnerability reports against a Model Context Protocol (MCP) SDK she helps maintain. One carries a CVSS score, a numeric severity rating, of 7.4; the other scores 5.9. The team argues over whether both deserve the highest urgency.

The MCP SDK tier labeling rules define the top priority label, `P0`, by two tests. An issue is `P0` if it is a security vulnerability with a CVSS score of 7.0 or higher (High or Critical severity), or if it is a core functionality failure that prevents basic MCP operations. The 7.4 report meets the first test, so Priyanka labels it `P0`. The 5.9 report falls below the 7.0 threshold and would qualify only if it also prevented basic MCP operations.